Priya runs a customer support agent on Claude Managed Agents, and her manager asks each afternoon how much one long session has consumed and whether it has a spending cap. She has been adding up individual model requests in a spreadsheet.

The session records this for her. The `session.usage` event (`BetaManagedAgentsSessionUsageEvent`) is a periodic snapshot of the session's cumulative usage and tracked list cost. The beta List Events endpoint returns it:

```bash
curl -G https://api.anthropic.com/v1/sessions/$SESSION_ID/events \
    --data-urlencode 'types[]=session.usage' \
    -H 'anthropic-version: 2026-10-21' \
    -H 'anthropic-beta: managed-agents-2026-04-01' \
    -H "Authorization: Bearer $ANTHROPIC_API_KEY"
```

Each snapshot has an `id`, a `processed_at` timestamp for when it was taken, a `usage` object, and an optional `budget`. That `budget` is the session's configured budget at snapshot time, and it is null when the session has none.